**TypeScript: project plugin plus one from my home directory?**

*Claude Agent SDK, TypeScript. One plugin at `./local-plugin`, another under `.claude/custom-plugins/shared-plugin` in my home folder. How?*

Compute the second path with Node's built-in `os` and `path` modules, then list both plugins in the `plugins` option:

```typescript
import { query } from "@anthropic-ai/claude-agent-sdk";
import * as os from "node:os";
import * as path from "node:path";

for await (const message of query({
  prompt: "Hello",
  options: {
    plugins: [
      { type: "local", path: "./local-plugin" },
      {
        type: "local",
        path: path.join(os.homedir(), ".claude", "custom-plugins", "shared-plugin")
      }
    ]
  }
})) {
  if (message.type === "system" && message.subtype === "init") {
    console.log("Loaded plugins:", message.plugins);
  }
}
```

`os.homedir()` provides the home directory, which matters because the SDK leaves tilde paths unexpanded. The init message check at the end confirms that both loaded, since a path that doesn't exist is skipped and the session carries on.